**Is a tool's schema cached when no output format is set?**

A Claude API request may leave out `output_config.format` and still have a JSON schema cached for up to 24 hours after last use. That happens when a tool's names and inputs are schema-validated through the grammar pipeline that JSON outputs also use. The shared pipeline brings the same qualified zero data retention (ZDR) eligibility, including restrictions for Covered Models. The feature in question is strict tool use (`strict: true`).